`/claude-security` is the Claude Security plugin's command at the Claude Code prompt. Entered alone, it opens a menu of jobs such as **Scan codebase**, scanning a set of changes, and **Suggest patches**. You can skip the menu by passing the job as arguments:

```text
/claude-security scan my branch
```

Plain language works as well, for example "scan the whole repo with the Claude Security plugin".